# Retry, fix, or go back to the customer? An on-call guide for Linked billing

Use this guide when something fails in Linked billing, the Claude Platform beta in which a customer approves your OAuth app and your back end bills Claude API requests to their Claude organization. Failures appear at three points: the callback to your redirect URI, the code exchange at `auth.claude.com` (where the authorization code is traded for tokens), and billed requests.

## Send it again

- **The code exchange timed out.** Send the same code once more.
- **`user_profile_billing_not_authorized` on a first request.** A new connection can need about 10 seconds after the exchange. If the refusal fell within them, wait for them to pass and resend. A refusal that continues needs investigation.

## Fix your side

- **`unauthorized_client` from the exchange.** The usual causes are a missing operator service account, a missing default workspace, or an archived workspace.
- **`invalid_grant` from the exchange.** The redirect URI or PKCE verifier was wrong, or the code had expired or been used. A wrong URI or verifier spends the code, so the customer has to approve again after your correction.

## Look at the customer's side

- **`user_profile_not_billable`.** The organization may be impossible to bill, for example because it has no billing set up.
- **`linked_organization_spend_limit_reached`.** Spend through your app hit the customer's cap, their organization hit its own monthly spend limit, or no credit on their account can pay.

## The callback has `error` and no code

No connection was made, and there is nothing to exchange.

For billed requests on `/v1/messages`, read the code from `error.details.error_code`. A request with `bill_to` set to `"user_profile"` is either billed to the customer or refused, so none of these refusals moves the charge to your organization.